**I'm pretty new to this. I tried to enable a connector through the API and it came back saying it "requires setup." What am I supposed to do with that?**

Hand it to an owner of your organization. In the beta Connectors API on the Claude Platform, the error `connector_requires_setup` (HTTP status 400) means that enabling this connector needs input only claude.ai's settings can take. For that reason, the connector cannot be enabled through the API. An owner has to enable it in claude.ai, and when they do, the Connector Request is approved. The error's details object, `BetaConnectorRequiresSetupErrorDetails`, has a `setup` field naming the input that is needed.